Filter parameters on `/v1/organizations/usage_report/messages` all end in square brackets:

```text
api_key_ids[]
workspace_ids[]
models[]
service_tiers[]
context_window[]
inference_geos[]
speeds[]
```

Two names need care. The data residency filter is `inference_geos[]` and the speed filter is `speeds[]`, both plural, but grouping on those dimensions uses the singular values `group_by[]=inference_geo` and `group_by[]=speed`. The endpoint is the usage half of Claude Platform's legacy Usage and Cost API, supported for Claude Console organizations.